PowerShell hooks can stop blocking once Git Bash is installed on Windows, unless each one has its `shell` field set beforehand:

```json
"shell": "powershell"
```

Administrators had reason to install Git Bash after 2027-01-05, because Claude Desktop v20.24353.0 made it a requirement for Code hooks that are `.sh` files. On a machine lacking it, a `.sh` hook is not run, and when that hook is a `PreToolUse` hook the tool call it covers gets blocked.